Claude Desktop's SSH remote sessions, which run a remote server and the Claude Code engine on another machine, can start on a Linux or macOS host where SFTP is turned off or doesn't work. The device must run Claude Desktop 3.1623.0 or later and connect with the OpenSSH client, because the app's built-in SSH client needs SFTP. The host must provide a POSIX shell with `sh` and the standard Unix tools, a Base64 decoder (`base64` or `openssl`), and a SHA-256 tool (`sha256sum`, `shasum`, or `openssl`). Setup fails when any of these is missing.